**Decision Guide: Does Coteach Match the Task?**

The Claude marketplace lists a plugin called Coteach. Four questions help a teacher compare a task with what the listing says the plugin is for.

**Who is doing the work?** Coteach is aimed at K-12 math educators. A person teaching mathematics at any level from kindergarten to twelfth grade falls within that stated audience.

**What is being made?** The product is a classroom-ready math diagram, created directly in Claude. The tools named on the listing reflect that focus: there is just one, `CreateDiagrams`.

**Where will the diagram be used?** By the listing's account, Coteach is useful for lesson planning, for worksheets and for practice problems. It also names visual scaffolds, which are pictures that support students as they learn a concept.

**Which kind of visual is needed?** Six scaffolds are offered on the listing as examples:

| Visual needed | Named as an example on the Coteach listing |
|---|---|
| Number line | Yes |
| Tape diagram | Yes |
| Array | Yes |
| Area model | Yes |
| Coordinate plane | Yes |
| Fraction model | Yes |

A teacher who wants an area model for a set of practice problems matches the stated audience, use and visual type. So does one who needs a coordinate plane while planning a lesson. These uses are the listing's own description of Coteach, and `CreateDiagrams` is the only tool it names.